**Fixing a plugin that loads in only one tab**

If a user's plugin shows up in just one tab of Claude Desktop on third-party (3P) and was uploaded with an earlier version of the app, uploading it a second time is the remedy. The expected reach covers chats, tasks, scheduled tasks, and Code sessions alike. A shared name can also explain an absence: wherever an organization plugin with the same name loads, the uploaded plugin does not.